To learn whether a Claude Enterprise MCP tunnel trusts a certificate or token that nobody can account for, compare what should be there with what the tunnel's page shows. The expected side comes from the engineer who runs the stack, as a list of certificate authorities (CAs). An Owner or Primary Owner then holds that list against the page's **Certificates** and goes through the tokens one by one. Within the compromise response, this two-person comparison is called "check each tunnel."